**Can the plugin lists in a profile update be trusted as complete?**

Several situations leave gaps in `plugin_ids_added` and `plugin_ids_removed` for an updated Claude Code agent proxy profile. Connecting a credential may add plugins automatically, a list may hit its cap, an entry may not be a plugin identifier, or the change may be undeterminable. Both lists can also be blank because of customer-managed encryption keys, or because their use is unknown. One flag covers all of these on `ccr_agent_proxy_profile_updated` in the Claude Compliance API (`GET /v1/compliance/activities`): `plugin_ids_incomplete`. Updates that did not set plugins report false, and events predating these fields omit it.